Dreaming in Claude Managed Agents handles two kinds of clutter when it reorganizes a memory store, which holds an agent's saved memory. Entries that duplicate one another are merged, and entries that have gone stale are replaced. Anthropic described this cleanup in the May 6, 2026 changelog entry that introduced dreaming as a research preview.